`session.id()` is the first argument of `client.beta().sessions().events().send(...)`, the beta Java SDK method for posting a user message in Claude Managed Agents. The recipient is therefore a session, which is started from an agent and an environment, and not the agent, which is the reusable definition of model, system prompt and tools.

```java
client.beta().sessions().events().send(session.id(), EventSendParams.builder()
    .addEvent(BetaManagedAgentsUserMessageEventParams.builder()
        .addTextContent("Summarize the repo README")
        .build())
    .build());
```

The session's event stream should be opened before the send.